**Q: How do I track how many users have imported their claude.ai history into Claude Desktop on 3P?**

Count the `desktop_claude_ai_import` telemetry event. Claude Desktop on 3P, which routes inference through a third-party provider, logs it for each claude.ai history import. For sign-in imports, the event names the source organization.

Getting the event requires OpenTelemetry export to your organization's collector with `otlpDesktopLogLevel` set to `info`, on version 2.26454.0 or later. Because users can run the import more than once and each run is logged, count who imported instead of treating the total number of events as the number of people.